**Does Anthropic run everything on its own machines, or do other companies handle my API data?**

I'm new to the Anthropic API and had pictured one Anthropic data center somewhere. Is that how it works?

**Answer:** Other companies are involved. For its commercial products, such as the Anthropic API and Claude Enterprise, Anthropic uses multiple cloud service providers to process customer data. You can see which providers these are in Anthropic's Subprocessor list, the document where Anthropic records them. This description applies to the commercial products only. The consumer plans (Claude Free, Pro and Max, including Claude Code used from accounts on those plans) are handled in a separate Anthropic Privacy Center article.